**`max_tokens` and `model_context_window_exceeded` on an eager tool stream**

`max_tokens` and `model_context_window_exceeded` are `stop_reason` values in the Claude API, and either can end a response in the middle of a tool's input. When tools use `eager_input_streaming`, the partial input usually parses anyway, so the client must not run a tool after either stop. The remedies differ. After `max_tokens`, retry the request with a higher `max_tokens` value. After `model_context_window_exceeded`, shorten the conversation.